According to its claude.com marketplace listing, the SEO & GEO & AEO Optimizer - Automations.app plugin handles link and content work in addition to technical site checks. On the link side, it audits backlinks (links pointing to a site from other sites) and improves internal links (links between a site's own pages). On the content side, it plans content, drafts article briefs, and writes concise, source-backed answers.